**Stale tool output: let the API drop it**

After many tool calls, a conversation with Claude holds logs and screenshots that are no longer useful. Deleting them in the application's own code invalidates later thinking on models with preserved thinking, so the clearing is left to the Claude API. The feature for this is context editing, in beta under the header `context-management-2025-06-27`. It clears old tool results together with any images inside them when the request's `context_management` holds an edit of type `clear_tool_uses_20250919`.